**We run Slack Enterprise Grid. My audit script's workspace count is lower than the number in our Grid. What am I doing wrong?**

Possibly nothing. The Claude Tag API omits Enterprise Grid workspaces that aren't set up, so List Slack Workspaces can return fewer workspaces than the Grid contains. Reading every page of the list is still required, but it won't surface the omitted ones.

Look in claude.ai for any Grid workspaces that aren't set up, and add them to your report from there. An audit of a Grid should also list the channels stored under the Grid's own ID. The API is a beta feature restricted to Claude Enterprise organizations.